The treasurer of a US nonprofit is drafting next year's budget and needs a line for six staff members who will use Claude for grant writing and donor letters. Nobody is a heavy user, and she wants to compare paying month by month with committing for a year.

Standard seats on the Claude Team plan cover this group. A Standard seat costs $25 per member per month when billed monthly, or $20 per member per month when billed annually. Six seats come to $150 a month on monthly billing, or the equivalent of $120 a month on annual billing.

These are US prices and exclude applicable taxes. Pricing, currency and tax handling vary by region, and Anthropic can change prices and plans at its discretion. She should check claude.ai/upgrade for current local pricing before finalizing the figure.